**Any discount for bulk jobs on Claude Haiku 5.5?**

*Big extraction backlog. Is batching cheaper, and does that cover output tokens too?*

Yes to both. Requests sent to Claude Haiku 5.5 through the Batch API are 50% off, and the discount applies to input tokens and output tokens alike.

As a worked example, a prompt of up to 100,000 tokens normally costs $0.10 per million input tokens and $0.50 per million output tokens on Claude Haiku 5.5. Halving those rates gives $0.05 and $0.25 per million tokens when the same work goes through the Batch API.